**We run the Claude Code self-hosted runner with `--trust-workspace false`. Safe to update to 2.1.339 without prep?**

No. Claude Code 2.1.339 (December 7, 2026) made a breaking change to that flag on the self-hosted runner, and the preparation belongs before the update. Put everything that sessions need into the host's `settings.json`:

- the allow rules
- the folders, written as full paths
- the sandbox hosts
- the model

Review what your sessions depend on in each of those four categories, add it to the host's file, and only then update. The same applies if you're jumping from a version older than 2.1.339 to a later one, since you cross this change on the way.